**`GSSAPIDelegateCredentials` in Claude Desktop SSH sessions**

`GSSAPIDelegateCredentials` is the Kerberos delegation setting in an SSH host entry. With either SSH client, Claude Desktop leaves it off on the connection that carries the session, so the host doesn't receive the user's Kerberos ticket over that connection, even with this line in the entry:

```
GSSAPIDelegateCredentials yes
```

A `ProxyJump` host is a separate case. It is reached by a separate `ssh`, which applies the jump host's own entry.